An analyst at a freight-quote service wants Claude costs broken down by model, workspace, API key, service tier and product, with token types shown separately too. That looks like six groupings, and she also wonders why `actor` is `null` in every row.

The beta Usage and Cost Analytics API on Claude Platform accepts up to five `group_by[]` dimensions, and her first five fill that allowance. The token split still fits: `GET /v1/organizations/analytics/cost` can also split by `cost_type` and `token_type`, and those two aren't counted in the five. `actor` is `null` because any dimension that a request doesn't group by comes back as `null`.

Every filter works on both `/cost` and `/usage`, so she can narrow the two queries identically. The `description` grouping of the legacy cost report (`GET /v1/organizations/cost_report`) is not available on `/analytics/cost`.